"Plan a year-end campaign with Claude" is a nonprofit marketing tutorial on Claude Academy. It uses Claude Cowork to plan a year-end campaign for an organization that has no marketing staff. The tutorial follows an operations lead as Claude builds a plan around her available hours, drafts the campaign's appeal, and later turns the results into a short deck for the board.